PR Steward, the agent that works on a team's open GitHub pull requests, starts each session with one repository: the one that the pull request belongs to. The session can both read and write that repository. It can also fetch public repositories on github.com. In addition, GitHub search on github.com can return results from other github.com repositories that the organization has added for PR Steward. This describes a session in an Anthropic-hosted environment.